Building agents for the work analysts want to hand off is the job of embedded AI engineers, who sit with a firm's investment teams. Firms also name owners for the skills Claude follows and for the evals (evaluations) that test its work. Anthropic gives these as examples of roles that investment firms had no need for earlier and add as they adopt AI, in its guide titled "The AI investment firm".